`tool_use` deltas and text deltas are two kinds of incremental update in a streamed Claude API response. A text delta carries a direct update to the text. A `tool_use` delta carries a partial JSON string. Their timing can also differ: `tool_use` streaming events may be separated by delays, because the model emits one complete key-value pair at a time. This description comes from the evaluation in the Claude Cookbook guide "Retrieval augmented generation", published July 2, 2024.